What reviewers should look for lives in Amara's head and in a wiki page few people open. As tech lead for a hotel booking system, she wants Claude's pull request (PR) reviews to follow her standards every time.

She writes the review policy as `REVIEW.md` at the repo root and divides it into the passes her organization cares about, such as:

- bugs and logical errors
- security and vulnerabilities
- compliance against the spec (`spec.md`), the implementation plan (`plan.md`) and design principles

The file has two more jobs. It defines what counts as Important as opposed to a Nit, the two severity labels that findings carry, and it says what the review should skip. Once Amara adds it, the policy in `REVIEW.md` is applied to all PRs. Findings under that policy inform the human approver and do not approve or block a PR on their own.